An appeal of a refused version asks Anthropic to reverse a refusal, the decision in Anthropic's directory that stops one version of a plugin. It is filed from the plugin's page in the developer portal (claude.ai/directory/manage). When Anthropic agrees with the appeal, the version that was refused is published. The appeal concerns that specific version, so a new commit replaces the version and the appeal stops applying.